**Q: What does an account brief from the Crossbeam Skills plugin actually contain from Crossbeam?**

Account briefs come from the `ecosystem-informed-account-brief` skill, one of six in the Crossbeam Skills plugin listed in the Claude marketplace. The skill produces a structured account brief and enriches it with Crossbeam's ecosystem intelligence and signals. Three kinds of enrichment are named in the listing: partner overlap, ecosystem relationships and recent partner activity signals. A member of a partnership or go-to-market team who wants a brief on an account with partner context included would use this skill.